**Is MCP Core Maintainer a permanent title?**

*I thought that once you reached that level you kept it regardless of activity.*

It can lapse. SEP-2148, the Model Context Protocol (MCP) Contributor Ladder created 2026-01-15, provides that a Core Maintainer who takes no part in governance or technical decisions for 6 months may be moved to emeritus status, the standing for inactive role holders. Lead Maintainers conduct the review that precedes such a move. Because the role carries so much trust and visibility, Core Maintainers are also expected to proactively let the project know when their availability drops.